The growth-pulse skill belongs to Anthropic's Small Business plugin, which is published in the GitHub repository anthropics/knowledge-work-plugins. The skill has an output template that sets the length and order of its report, called a growth pulse. The report is limited to one page. It puts the story first, places the numbers underneath, and finishes with three actions. The template states the rule this way: "One page. The story first, the numbers underneath, three actions at the end."